Per-model dashboards can pair the wrong attempt with a tier, region or speed value. With server-side fallback, the Claude API beta that lets another model continue after a refusal, one stream can span two attempts, and these values belong to whichever one opened it, not necessarily to the model that completed the answer. The reason is that they are taken from the opening `message_start` event. The affected fields are `usage.service_tier`, `usage.inference_geo` and `usage.speed`.